A brand manager at a furniture company keeps receiving AI-generated mockups that look tidy but use the wrong typefaces and colors. She wants to know how a design team got generated work to look like its own.

Nate Parrott, a product designer at Anthropic, addressed this while building the small internal prototype that became Claude Design. His first version, in which Claude produced HTML beside a chat, was useful but incomplete, because in his view product design is driven by applying knowledge of the product and brand one works on. His next step was to distill the essence of Anthropic's brand into prompts. That covered the fonts, colors, assets and principles that Anthropic's products use, and he says it took a while. The effect he reports is that when he types a prompt into the tool, the output complies with the Anthropic brand guide.